**Q: I got Claude Sonnet 5.5 to request a tool once, but how do I keep things going until it actually answers? Python SDK, thinking turned on.**

Loop on the stop reason. Start a history list with your user message, then keep running tools and sending follow-up requests while `response.stop_reason` equals `"tool_use"`, which means Claude wants a tool called. The Claude Cookbook notebook "Extended thinking with tool use" follows this pattern for `claude-sonnet-5-5`. In the code below, `response` holds the first reply and `weather` is your own tool function. The loop exits once Claude gives its final answer.

```python
full_conversation = [user_message]
while response.stop_reason == "tool_use":
    full_conversation.append({"role": "assistant", "content": response.content})
    tool_results = []
    for tool_use_block in (b for b in response.content if b.type == "tool_use"):
        tool_result = weather(tool_use_block.input["location"])
        tool_results.append(
            {
                "type": "tool_result",
                "tool_use_id": tool_use_block.id,
                "content": json.dumps(tool_result),
            }
        )
    full_conversation.append({"role": "user", "content": tool_results})
    response = client.messages.create(
        model="claude-sonnet-5-5",
        max_tokens=16000,
        thinking={"type": "adaptive", "display": "summarized"},
        output_config={"effort": "xhigh"},
        tools=tools,
        messages=full_conversation,
    )
```